To keep workflows running as it grows, one legal AI company does not depend on a single route to Claude. Its traffic can go through Amazon Bedrock, Google Cloud, or the native Claude Platform, and the switch among the three happens automatically. The component responsible is a custom harness, built in-house by Eve Legal, whose platform for plaintiff-side law firms is described in an Anthropic case study.